Default credential resolution in the Claude API TypeScript SDK is what happens when `new Anthropic()` receives no arguments. The client can draw on three sources: the `ANTHROPIC_API_KEY` environment variable, the `ANTHROPIC_AUTH_TOKEN` environment variable, or a profile created by `ant auth login`. Since one of these can supply the credentials, an API key should not be hardcoded in the program.

```typescript
import Anthropic from "@anthropic-ai/sdk";

const client = new Anthropic();
```